Every afternoon a procurement manager fed Claude one instruction at a time: summarize these bids, now compare them, now draft the recommendation. He wondered whether the back-and-forth was necessary. With Claude Opus 5.5, Anthropic advises putting the whole job in the first message by saying what done looks like. That message should cover three things: the goal, the finished output, and the points at which Claude should stop and ask. In his case, he could explain that he needs to choose a vendor, that he wants a recommendation memo with a comparison table, and that Claude should check with him before dropping any bidder. Anthropic's reason is that Opus 5.5 carries long, multipart work through to the end better than Opus 5 did.